When a request needs code to be run or files to be worked on, Claude moves the work to the cloud and hands back a completed document, analysis, or deck. Requests that need neither are answered quickly, as in an ordinary chat. Both paths open from the same place, since conversations begin as a chat in the unified Claude experience, Anthropic's merger of chat and Cowork that reached Claude Enterprise in October 2026.